Counting filings by period and counting trademarks by attributes each have a tool named for the job: `count_filings_by_period` and `count_trademarks_by_attributes`. Evidence on coexistence, crowded fields and disclaimers likewise has three matching tools, `get_coexistence_evidence`, `get_crowded_field_evidence` and `get_disclaimer_evidence`. Claude gets these counting and evidence tools from GleanMark, a USPTO trademark research plugin in the Claude marketplace.